Estimating costs for a landscape-design assistant, a developer assumes that any altered request parameter throws away the entire Claude API prompt cache. The estimate comes out too gloomy.

The cache has three tiers, in render order: tools, system, messages. A change invalidates only its own tier and the ones below it.

- Switching the model, or adding, removing or reordering tool definitions, loses all three.
- Changing system prompt content or `speed`, or toggling web search or citations, keeps tools and loses system and messages.
- Changing `tool_choice`, images or message content loses messages only.
- A `thinking` or `effort` change always loses messages; its effect on tools and system is model-specific.

When a client uploads a garden photo, for instance, the assistant's cached tool definitions and system prompt survive.